A property-management startup keeps a hand-edited spreadsheet of its maintenance-triage agent's runs: who started each one, when, and roughly what it cost. The sheet is always out of date.

For Claude Managed Agents (beta on the Claude API and Claude Platform on AWS), the Claude Console already keeps this list. The Sessions page at `platform.claude.com/sessions` shows every session in the workspace, each with its status, agent, token usage, cost, creator and creation time. Selecting a session opens the session viewer, where the team can inspect what the agent did during that run without writing code.

Access to the session viewer is restricted: only Developers and Admins can use it. If the startup's operations lead can't open a session, the thing to check is whether that person is a Developer or an Admin.